The contract-review skill in Anthropic's Small Business plugin, kept in the anthropics/knowledge-work-plugins GitHub repository, includes a reference file named `gotchas.md`. It covers four edge cases in contract analysis and presents each as a Good/Bad pair of examples. The four cases are flagging standard boilerplate as a red flag, overlooking clauses that are missing from the contract, truncating large PDFs partway through the analysis, and ignoring whether the contract is a counterparty's template or a negotiated draft.